**Worked example: preflighting a call-reporting feature**

Suppose a developer has a Zoom Phone reporting feature that misbehaves. It reads legacy v1 call logs, consumes webhook events, and does not use SMS. Before deep debugging, the developer opens the Zoom Phone 5-Minute Preflight Runbook, the seven-step checklist in the phone skill of the partner-built Zoom plugin in Anthropic's knowledge-work-plugins repository. Two of its steps prove most relevant here.

Step 1 covers product prerequisites. The developer confirms that Zoom Phone licenses are assigned and that admin access to the Phone settings is available. The third item, completed 10DLC/SMS setup, applies only if SMS is required, so it does not apply to this feature. It would apply if the feature later required SMS.

Steps 2 to 4, on app and OAuth, integration surface and event/data correlation, raise no problems in this example.

Step 5 covers migration posture, and the developer compares the project with its three items:

- A planned new report would read legacy v1 call logs. The runbook says not to build new features on them, so that plan has to change.
- The webhook consumer does not recognize `call_element` event names or fields. The runbook expects consumers to be ready for them.
- The code handles one payload shape only. The runbook calls for a field-mapping adapter for old and new payload shapes.

The developer records these three gaps, then continues to step 6, security controls, and step 7, the fast decision tree.